The project manager at a moving company asks a developer to list what remains before customers can chat with the Claude support agent about booking dates and box deliveries. The prompts and tools already work in Python tests, but nothing connects them to customers.

Integrating Claude into a support workflow comes down to two steps. First, create an API wrapper around the chatbot code. Flask or FastAPI, for example, can turn the code into an HTTP service, and that service could offer Server-Sent Events (SSE) for real-time streaming, caching, and context retention for users who leave and return. Second, build a web interface: a user-friendly web UI through which customers interact with the Claude-powered agent. The developer's list therefore has one back-end item and one front-end item. The API service is needed because deploying Claude as a real-time support chatbot requires one.